A local `.env` file, and never the chat, is where the Anthropic API key belongs when a founder uses Anthropic's Claude Code skill for Claude Managed Agents. The key must be for the founder's own account, and the flow includes creating it at platform.claude.com → API keys. Claude Code also has to be installed and signed in. Runs cost cents, according to the README of this skill, launch-your-agent.